A tool call from an async tool can still be running when a Claude message thread reaches its threshold compaction trigger (beta header `compact-2026-01-12`). Compacting a thread means creating a new one from the `compaction` block, which holds the summary, and that new thread cannot accept the results the unfinished call produces later. Account for such pending calls before creating the thread from the summary.